A solo developer named Wen is polishing a recipe app and cannot settle the gaps between buttons, the accent shade or the heading font. Typing "a bit more space" and "slightly warmer" to Claude has not produced what Wen pictures.

The `design-playground` template in the Playground plugin is meant for this kind of choice. The plugin's playground skill makes playgrounds, single HTML files with controls on one side, a live preview on the other and a prompt with a copy button at the bottom. The `design-playground` template covers visual design decisions: components, layouts, spacing, color, and typography. Wen's three open questions fall under spacing, color and typography. With such a playground, Wen adjusts the controls, judges the result in the preview, and copies the generated prompt back into Claude.